**Claude Code cost metrics are approximations**

Claude Code cost metrics are approximations, as the troubleshooting guide in Anthropic's `claude-code-monitoring-guide` repository notes under "Incorrect Cost Calculations", the entry for cost metrics that do not match expected values. For official billing, the guide sends each group of users to a different place. Anthropic API users check the Anthropic Console, AWS users check AWS Cost Explorer, and Google Cloud users check GCP Billing.